Because nobody is present when a cron firing creates a session in Claude Managed Agents (beta), four questions get answered in advance. Which agent runs, and where? Those are the required `agent` and `environment_id` fields, written exactly as for `sessions.create`. When does it run? That is `schedule`. What sets the run in motion? That is `initial_events`. A developer may also add files, GitHub repositories, memory stores or vaults if the session needs them. The object that stores all of these answers together is the scheduled deployment.